# Containing a fan-out: what code may run, and how many agents may start

An agent that delegates to parallel subagents raises two containment questions. Anthropic's orchestration mode example, a Python script for the Claude API using `claude-opus-5-6`, answers both minimally because it is intentionally small. Orchestration mode is a session switch under which the model uses a Workflow tool to launch subagents by default. Harnesses for real workloads typically add three things: sandboxed orchestration scripts, durable journaling and budget enforcement. The first and third concern containment.

## What code may run

The example's bash tool passes model-written commands straight to the host with no sandbox, and fan-out puts several agents with that access to work simultaneously. It therefore belongs only in a directory and environment you are comfortable exposing, and it needs sandboxing before any use beyond local experiments.

Its plans, by contrast, are plain data. Workflow accepts a flat list of subtask strings. A production harness typically lets the model write a short orchestration program with branches, loops and reduce steps, and executes that program inside an isolated interpreter.

## How many agents may start

Two constants shape the example's fan-out. `MAX_CONCURRENT = 10` limits how many subagents run at the same time, and `MAX_TOTAL_SUBTASKS` limits how many subtasks one Workflow call may queue:

```python
subtasks = all_subtasks[:MAX_TOTAL_SUBTASKS]
```

Neither counts across calls. When subtasks are dropped, the tool result tells the model to rerun them in a follow-up Workflow call. Budget enforcement closes this gap: the harness tallies every subagent launched during the entire session and refuses to go past a hard cap, so a runaway plan cannot exhaust your quota.